**Q: Wouldn't Claude Cowork write a better incident review if I let it look at every ticket and deploy we have? More context seems safer.**

Set a time range instead. When your Claude Cowork prompt ties the search to the incident's timestamps, tickets and deploys are bounded by that window, and the suspect list stays short and relevant. In practice, you ask for "tickets from the impact window" and "deploys from the prior 24 hours" as part of the request for the incident review. The impact window is the period when customers were affected, and the 24 hours are those before the incident started.